**Scripts in a skill directory and token use**

Scripts stored in an Agent Skill's directory can run without their contents being loaded into Claude's context. The script executes, and only its output consumes tokens, which keeps the context efficient in Claude Code. The key instruction to put in the skill's SKILL.md is that Claude should run the script rather than read it.